Does the test suite even notice the style guide? A newsroom developer wonders this before spending a week polishing the instruction file that a Claude-powered headline editor reads. The suite grades rewritten headlines, but nobody has shown that those grades depend on the file.

There is a quick experiment in the `/claude-api hillclimb` workflow, which improves a Claude app by editing it and rerunning a fixed eval round after round. Disable the mechanism being tuned, here by withholding the instruction file, and run the eval again.

Compare the result with the baseline. If the score barely drops, the eval isn't measuring the file, and no amount of tuning will show up in its number. When several evals or slices are available, the developer should climb on one whose score the file really drives.